# Name that feature: reading fragments of Claude API Java code

Someone who inherits a codebase built on the Anthropic Java SDK can often identify a Claude API feature from one line. Four fragments follow, each with its reading.

**Fragment A**

```java
.previousMessageId(previous.id())
```

This is cache diagnostics, which is non-beta. The call sits on a `DiagnosticsParam` builder and ties the request to the earlier response, so the code belongs to a turn after the first. Look nearby for a `CacheControlEphemeral` marker on the block being cached.

**Fragment B**

```java
.container(response.container().get().id())
```

A follow-up request is reusing the container id of the prior response, as non-beta programmatic tool calling does. Two signs confirm it: the class `CodeExecutionTool20260120`, and a `Tool` that permits code execution as its caller through `.addAllowedCaller(Tool.AllowedCaller.CODE_EXECUTION_20260120)`. `ContentBlockParam` is another key type of the feature.

**Fragment C**

```java
.outputConfig(BetaOutputConfig.builder().taskBudget(BetaTokenTaskBudget.builder()...))
```

Here the request sets a task budget, a `BetaTokenTaskBudget` placed within the output config. The request goes through `client.beta().messages()`, the endpoint that task budgets share with context editing (`BetaContextManagementConfig`) and the MCP connector (`BetaMcpToolset`).

**Fragment D**

```java
Tool.InputSchema
```

`Tool` and its nested `Tool.InputSchema` are the types behind strict tool use. The fragment alone does not prove that the feature is active, because `Tool` also appears in programmatic tool calling. It does place the code on the non-beta side, where strict tool use runs on `client.messages()`.